**Custom tool `name` rules in Claude Managed Agents**

The `name` of a new custom tool, meaning a tool your application defines and runs, is subject to restrictions in Claude Managed Agents (beta). It can't begin with `mcp__`, it can't begin with `ant__`, and it can't equal the name of a built-in agent tool: `bash`, `read`, `write`, `edit`, `glob`, `grep`, `web_fetch`, or `web_search`. Any request that violates this rule returns a 400 error.